Before training two new assistants, Mei, who manages operations at a real estate office, wants a checklist of every job their new Claude plugin can handle for the office's GoHighLevel bots.

MakeBox's AI Agents for GoHighLevel plugin includes eight skills, each covering one kind of job:

- `create-ai-agent` creates a new AI agent.
- `more-gohighlevel-tools` reads or changes other parts of GoHighLevel.
- `review-agent-answers` checks how an agent really answers customers.
- `set-agent-actions` gives an agent an action or changes one.
- `set-agent-hours` sets when an agent may answer or follow up.
- `show-ai-agents` lists the agents and explains each one.
- `switch-agent-mode` switches an agent on, off or to suggestion mode.
- `write-agent-instructions` writes, improves or changes an agent's prompt.

Seven of them concern AI agents, and `more-gohighlevel-tools` is for use when no other installed skill fits.